# Capabilities Compared with Tool Names in Vybit Notifications

Vybit Notifications, a plugin in the Claude marketplace that integrates Claude with the Vybit notification platform, is described in two ways: as a set of capabilities and as a list of tool names. A "vybit" is Vybit's term for a notification endpoint. The table sets the capabilities beside the tools whose names plainly match them.

| Capability | Tools with matching names |
|---|---|
| Create and manage vybits | `vybit_list`, `vybit_get`, `vybit_create`, `vybit_update`, `vybit_delete` |
| Trigger push notifications with custom sounds | `vybit_trigger`, `sounds_list`, `sound_get` |
| Browse and subscribe to public vybits | `vybits_browse_public`, `vybit_get_public`, `subscription_create`, `subscriptions_list`, `subscription_get`, `subscription_update`, `subscription_delete` |
| View notification logs | `logs_list`, `log_get`, `vybit_logs`, `subscription_logs` |

Two capabilities have no tool named after them: managing access permissions and monitoring API usage. Five tools likewise sit outside the table: `meter_get`, `get_current_time`, `peeps_list`, `peep_get` and `peep_create`. The listing does not say which capability each of these five serves.

The groups also differ in how many operations they name. The vybit and subscription groups each include update and delete tools, whereas the peep group names only list, get and create.